Enterprises usually spend weeks pitting AI tools against each other before committing to one, an exercise sometimes called a bake-off. Jordan Christensen, SVP of Data and AI Engineering at the healthcare company League, argued that change is fast enough to make such a comparison wrong by the time it ends. League therefore skipped the formal evaluation and chose Claude. Anthropic's case study dates the turning point to December, when a new generation of Claude models arrived and League's teams observed a step change in the work agents could carry.